Golfers ask a club's booking assistant which course has the most open tee times. The backend treats every API response as finished, so members see an empty reply whenever Claude scripts the lookups.

The app uses programmatic tool calling, where Claude's code calls the developer's tools from a code execution container (tool version `code_execution_20260120` or later). A Claude API response ending with `stop_reason: "tool_use"` is not the end of the work. The code is paused at a tool call, and it completes only after the developer returns the tool result.

That response holds two things to read. One is a `container` ID. The other is a `tool_use` block naming the tee-time tool, whose `caller` field identifies the code execution run that made the call. The fix is to check `stop_reason`, run the requested lookup and send the result back before showing members anything.